**Seeing extended-thinking progress in a Managed Agents session on Amazon Bedrock**

To tell that an agent is advancing via extended thinking, a client can look for a dedicated progress event in the beta List Events response. The event will not reveal what the agent was thinking: beyond its type, it holds only a unique `id` and a `processed_at` timestamp, because it signals progress rather than carrying content. Its object is `BetaManagedAgentsAgentThinkingEvent`, and its type is `agent.thinking`:

```
GET /anthropic/v1/sessions/{session_id}/events?types[]=agent.thinking
```